# Onboarding conversation: a guest policy finding in Claude Tag

A new administrator at a Claude Enterprise organization is finishing an audit with the beta Claude Tag API and brings a result to her mentor.

**New admin:** One channel has a guest policy of `allow`, and our policy forbids that. What do I do with it?

**Mentor:** Flag it. That's the closing step of the audit: mark settings and access that break policy. An unapproved channel with Claude turned on would be flagged the same way. Did the channel set that value itself?

**New admin:** How could it be otherwise?

**Mentor:** Settings can come from the channel, from its workspace, or from our Slack defaults, the organization-wide values in claude.ai. The API combines those levels and tells you the origin. You read the channel with inherited values, so look up the setting in the `sources` object.

**New admin:** What types can I see there?

**Mentor:** Four. `slack_channel`, with a `slack_channel_id`, is the channel's own value. `slack_workspace`, with a `slack_workspace_id`, is inherited from the workspace. `slack_default` means our Slack defaults. Plain `default` means that no level sets it, so the built-in value applies.

**New admin:** And if I want to know who made the change?

**Mentor:** Use Claude Tag Activity Feed events for that.

**New admin:** Could we keep the intended values ourselves and compare channels against them?

**Mentor:** Yes. For checking channels against configuration that we keep, we would sync settings from version control.